**Some rows in my Claude Platform cost export have no workspace at all, just `null`. Is that unattributed spend?**

It is attributed: if the export comes from the legacy Usage and Cost API, a `workspace_id` of `null` stands for your organization's default workspace. The default workspace does have a real ID with the `wrkspc_` prefix, like any other workspace, but the legacy reports don't show it. The Usage and Cost Analytics API handles this differently and reports the default workspace's usage and cost under its actual `wrkspc_` ID. Code that reads from both APIs needs to treat the legacy `null` and that ID as the same workspace.